An event organizer wants to invite a particular executive to speak, but she knows only the person's role and employer. She wonders what she is allowed to type. The Apollo plugin's enrich-lead skill is user-invocable, so she runs it herself as `/apollo:enrich-lead` followed by an identifier. Its argument hint reads "[name, company, LinkedIn URL, or email]".

The skill's own examples show five forms of input: a name at a company, a LinkedIn profile URL, an email address, a name with title and company, and just a title and company.

```
/apollo:enrich-lead Tim Zheng at Apollo
/apollo:enrich-lead https://www.linkedin.com/in/timzheng
/apollo:enrich-lead sarah@stripe.com
/apollo:enrich-lead Jane Smith, VP Engineering, Notion
/apollo:enrich-lead CEO of Figma
```

The last form matches the organizer's case, since it needs no personal name at all.